**Why analyses on a laptop won't start from a phone**

Hyun-woo, a materials chemist, works at a company that manages its own encryption keys for Claude. Analyses run on his laptop when he types at his desk, but nothing runs there when he sends the same request from his phone on the train.

That is how Claude Science works in an organization with customer-managed encryption keys (CMEK). An Owner can let members run Claude Science code on their own computers and on machines reached over SSH, unless the key covers only some workspaces. Code runs on these machines only when members send their messages from the Claude desktop app on their computer. Messages from the web or a phone don't run code there.

To run the analysis on his laptop or an SSH server, Hyun-woo sends the request from the desktop app.